# Decision guide: which route should approve Claude's Microsoft 365 connector?

A Microsoft Entra Global Administrator must approve the Microsoft 365 connector on every Claude plan. It happens once per tenant, which is your organization in Microsoft Entra. The route depends on what the administrator has.

**The administrator has a Claude account: approve from Claude.** Open the Connectors directory at claude.ai/customize/connectors, select **Microsoft 365**, and select the button that connects your account, such as **Connect** or **Add**. Choose **Work or school account** if asked, and sign in with the administrator account. Review the permissions Microsoft lists, select the checkbox that consents on behalf of your organization, and accept. This connects the administrator's own account, and others in the tenant can then connect with no prompt to approve permissions.

**An Owner sent a link from Claude: use the link.** Open it, sign in, review the permissions, and accept.

**The administrator has no Claude account: approve in Microsoft Entra.** Two apps have to be added to the tenant and approved, and neither can be skipped:

| App | App ID |
|---|---|
| M365 MCP Client for Claude | `08ad6f98-a4f8-4635-bb8d-f1a3044760f0` |
| M365 MCP Server for Claude | `07c030f6-5743-41b7-ba00-0a6e85f37c17` |

**Two cautions for every route.** The approval covers the whole Microsoft tenant and isn't confined to your Claude organization. Anyone in the tenant who has the connector in Claude can connect a work account afterward, whatever their Claude plan, unless you limit who can connect. The approval can also include permissions to change content, so choose what Claude can do immediately after approving.